**Files uploaded during a conversation in a Claude project**

A file uploaded during a conversation inside a Claude project stays separate from the project knowledge, the collection of documents that Claude uses across all of the project's chats. The file is not added to that collection. This kind of upload is the way to give Claude some context or an example without cluttering the project's knowledge base.